Get Federation Issuer, a beta organization endpoint of the Claude API, can be called with curl to retrieve a registered external OIDC identity provider by its ID:

```bash
curl https://api.anthropic.com/v1/organizations/federation_issuers/$FEDERATION_ISSUER_ID \
    -H 'anthropic-version: 2026-10-21' \
    -H "Authorization: Bearer $ANTHROPIC_API_KEY"
```

`$FEDERATION_ISSUER_ID` holds the `fdis_...` ID. Despite the variable name `$ANTHROPIC_API_KEY`, the bearer value must be an OAuth access token with the `org:admin` scope, because Admin API keys are not accepted.